A film post-production house lists its deployments so that an Owner can review the certificates on its MCP tunnel in Claude Enterprise. The developer writes down only the two that are running, leaving out one that was stopped last month and counting a cluster with two installs as one entry.

The list is incomplete. After a setup token is revoked, the check covers the certificate authority (CA) fingerprint of every install of the tunnel, including stopped installs and installs that share a cluster or host.

On Helm, print each fingerprint using that install's own name and cluster context. On Docker Compose, print it from that install's own deployment directory. A host that was added to an existing Docker Compose deployment uses its first host's CA.

With the full set in hand, the Owner compares it with **Certificates** on the tunnel's page.